One hundred and one preview values on a single request are enough for Claude Managed Agents (beta) to refuse a stream, and so is one entry of the wrong type, such as `session.status_running`. Either mistake comes back as HTTP 400, and the error points at the parameter that requests live previews of events still being generated. To fix it, trim the list to 100 entries or fewer and keep nothing except `agent.message` or `agent.thinking`. The parameter named in that error is `event_deltas`.